An accounting assistant on Claude Sonnet 5 reaches for a different bank or payroll integration in nearly every conversation. Its developer plans to mark those tool definitions `defer_loading` behind tool search, so that they are not all loaded, and has penciled in the 45% saving that Anthropic measured at 502 tools.

That figure answers a narrower question. In the August 19, 2026 measurement, a 20-issue triage job on Claude Sonnet 5 with prompt caching on, the agent's own two tools were always loaded and handled every tool call. No run called a tool from the added catalog, and none called the tool search tool. The result shows only what carrying unused definitions costs. It says nothing about cost or accuracy when the model has to look up a deferred tool and use it, so the developer needs to measure both on the assistant's own conversations.